Planning numbers is the status given to every estimated savings ceiling in Claude API cost optimization, whether for caching, batching, input hygiene, effort or model choice. They serve to rank levers and decide which deserve testing. They are not results and are not reported as such. Results come only from measurements taken in validation runs on the project's own workload, where changes are checked one at a time and kept or reverted.